Claude Code telemetry consists of events that leave out user data: they don't include code, file paths, or Bash commands. Users who want to opt out of telemetry anyway can set the `DISABLE_TELEMETRY` environment variable to any non-empty value, such as `1`. That opt-out also disables feature-flag fetching, and it stays in force until the variable is unset.